# Code review: a streamed tool call in PHP

A pull request adds a stock lookup to a PHP service that uses the Claude PHP SDK (v0.5.0 or later). It streams a request to `claude-opus-5-6` with tool definitions in `$tools`, concatenates the fragments of tool input into a string, decodes that string after the loop and runs the tool.

**Comment 1: drop the manual concatenation.** `MessageAccumulator` already turns stream events into a full message with parsed tool input, and supplies the stop reason and usage as well.

**Comment 2: nothing detects a truncated stream.** Check `isComplete()` ahead of `message()` and throw if it is false.

The revision applies both comments:

```php
use Anthropic\Lib\Streaming\MessageAccumulator;

$stream = $client->messages->createStream(
    model: 'claude-opus-5-6',
    maxTokens: 64000,
    tools: $tools,
    messages: [['role' => 'user', 'content' => 'Check the stock level of item A-100']],
);

$accumulator = MessageAccumulator::forMessages();
foreach ($stream as $event) {
    $accumulator->accumulate($event);
}
if (!$accumulator->isComplete()) {
    throw new RuntimeException('The stream ended early');
}

$message = $accumulator->message();
```

**Comment 3: validate before executing.** When the tool input is not valid JSON, the accumulated message holds it as empty. The stock lookup therefore has to check its input before it runs, rather than assuming that an item code is present.

**Comment 4: fragments are still fine for display.** If the interface should show the tool's arguments as they stream in, keep reading `$event->delta->partialJSON` when the delta is an `InputJSONDelta`, and note the capitalized `JSON`. Execution should use the validated input from `$message`.